**Q: I just came across `employment-legal` in Anthropic's claude-for-legal repository on GitHub. What does it actually cover?**

That is the Employment Counsel Plugin, and it handles in-house employment law workflows. It covers hiring review, termination review, policy drafting, handbook updates and wage and hour Q&A that takes jurisdiction into account.

The plugin is organized around a jurisdictional footprint, meaning the set of places where your company has employees. It learns that footprint at cold-start, the setup interview you run the first time you use it. According to the plugin's README in anthropics/claude-for-legal, this is how it knows which states you are in and what is different about each one.